**Surely a tool call that got cut off halfway would fail Zod validation, so the runner protects me?**

That assumption doesn't hold: a truncated tool input can still satisfy the schema. In the streaming beta tool runner of the Claude TypeScript SDK, inspect `stop_reason` after `finalMessage()` on every turn. A turn that contains a `tool_use` block should continue only on `tool_use` or `pause_turn`. Any other value, `max_tokens` for instance, means stop.

```typescript
for await (const messageStream of runner) {
  const message = await messageStream.finalMessage();
  const hasToolUse = message.content.some((b) => b.type === "tool_use");
  if (message.stop_reason === "refusal") break;
  if (hasToolUse && message.stop_reason !== "tool_use" && message.stop_reason !== "pause_turn") {
    throw new Error(`tool turn ended with ${message.stop_reason}`);
  }
}
```

Also stop on `schema_enforcement_failed`. The check matters especially on `@anthropic-ai/sdk` releases before 0.121.0, which run that turn's tools anyway.